Objects in an Enterprise Frontier Safeguards (beta) customer-owned storage bucket on Google Cloud become unreadable if the encryption key or its versions are disabled or destroyed. The same happens when Cloud Storage loses its grant on the key. Anyone managing Cloud KMS in that project should therefore leave the key, its versions, and that grant in place. The bucket's default key setting also stays unchanged.